**Added an IP to our Claude allowlist five minutes ago. Still blocked. Broken?**

It may just be pending. An edit to an organization's IP allowlist (the beta setting that restricts covered requests to listed IP ranges) needs as long as 15 minutes to take effect, so five minutes is too early to judge.

Claude Enterprise organizations can see longer delays in three places: connections that were already open, the Office add-ins, and Remote Tools. If you are testing through one of those, the change may arrive after the 15 minutes have passed.